During a screen-share, the founder of a real-time subtitle cleaner wants to show a colleague that a test film studio was charged for the Claude call just made. Scrolling through the JSON reply turns up nothing about payment.

Nothing is missing. A successful request under Linked billing, a beta feature of Claude Platform OAuth, returns a normal Claude API response that doesn't say who paid, so the bill is checked in the Claude Console.

The fastest evidence is on the customer's side. The Linked platforms page at https://platform.claude.com/keys/linked-platforms displays the app's spend this month against the cap within about a minute. Only members of the paying organization with the Admin or Billing role can open it, so the founder looks at it as such a member of the test customer, which is a second Claude organization that the founder's company owns.